**400 when deleting an RBAC group**

*DELETE on a group gave me a 400. Which codes should I expect?*

The Claude API's Delete RBAC Group endpoint has two specific error codes that come with HTTP status 400: `rbac_group_grants_owner_access` and `rbac_group_owner_access_unconfirmed`. To see whether you hit one of them, parse the response body and read `error.details.error_code`, since the status is identical for both. The request in question is `DELETE /v1/organizations/rbac_groups/{rbac_group_id}`, part of the RBAC (role-based access control) Groups API that is available to Claude Enterprise organizations only. The endpoint can return the Claude API's general HTTP errors too, so your handler should allow for failures that carry neither of these two codes.